**Q: I tried to name my Workload Identity Federation service account `CI_Deploy Bot` and it won't go through. Are there naming rules?**

Yes. In Workload Identity Federation (WIF) on Claude Platform, the `name` of a service account has to match this regular expression:

```text
^[a-z0-9-]+$
```

That pattern allows lowercase letters, digits and hyphens, and nothing else. Your name breaks it three ways: it has capital letters, an underscore and a space. `ci-deploy-bot` fits the pattern.

Length is also limited: a name needs at least 1 character and can have at most 255. The same pattern and length range cover the `name` of federation issuers and federation rules, so one naming convention can serve all three resource types.